Getting a first result from Zoom's MCP (Model Context Protocol) server in Claude can be as simple as listing recordings over a date range:

```text
recordings_list
  userId: "me"
  from: "2026-03-01"
  to: "2026-03-06"
  page_size: 10
```

Three things come before that call. A Zoom user OAuth access token is exported with `export ZOOM_MCP_ACCESS_TOKEN="your_zoom_user_oauth_access_token"`, the plugin is enabled or restarted so Claude restarts the bundled server definition, and tool discovery is verified. This sequence is the quick start of the `zoom-mcp` skill in the partner-built Zoom plugin.